**Q: beehiiv connector for Claude: which tools handle automations?**

The beehiiv connector, which links a beehiiv workspace to Claude, includes these six tools with "automation" in their names:

- `add_automation_step`
- `delete_automation_step`
- `delete_automation_trigger`
- `edit_automation_email_content`
- `get_automation`
- `get_automation_email_content`

Going by the names, two of them concern an automation's steps (one adds, one deletes), one deletes a trigger, one retrieves the automation, and two deal with automation email content (one gets it, one edits it). Automations are also among the areas of the beehiiv ecosystem that the connector's Claude marketplace listing says Claude can access.